# Change Request: Accept the Enterprise Frontier Safeguards Terms

**Platform:** Claude Platform
**Feature status:** Enterprise Frontier Safeguards (EFS) is in beta.
**Requested by:** Platform administration

**Description.** Anthropic approved our application. We propose to complete setup in the Verification Portal, link our existing internal organization, pick one new organization for the analytics team, and accept the EFS terms.

**What is being accepted.** Reviewers will see a single set of terms. It applies to EFS and to Enterprise Data Controls alike, and no second set exists for the latter. The administrator who accepts also confirms the program requirements, so the reviewers need to agree first that we meet them.

**Side effect.** The analytics organization doesn't exist yet. The portal usually creates a newly picked organization as the terms are accepted. If we stop at the terms and leave through **Finish without terms** or **Cancel**, it won't be created.

**Rollback.** We have no self-service rollback for three actions:

- accepting the terms
- linking an organization
- selecting **Customer use** for an organization

For that reason the setup plan must be approved before the change, including the real use of each organization. The reviewers must also have studied what getting access changes for our linked organizations before the administrator accepts.

**Verification.** Open the **Programs** page in the Claude Console (platform.claude.com/settings/programs). Access is in place when it shows **Configure**. If it doesn't, leave this request open.

**Follow-up work.** Because we intend to use EFS itself, the next task after **Configure** appears is adding cloud resources.